A developer building a parcel-tracking chatbot in Go logs every failed Claude API call the same way, so nobody can tell whether the API rejected a request or the network failed. The Anthropic Go SDK has one error type, `*anthropic.Error`, and you compare its fields instead of catching classes. Declare a variable of that type and let `errors.As()` fill it:

```go
var apierr *anthropic.Error
if errors.As(err, &apierr) {
	// the API returned an error response
} else if err != nil {
	// connection failure, client timeout, or mid-stream drop
}
```

The first branch covers every error response. When streaming, an error event sent inside the stream is found with `errors.As(stream.Err(), &apierr)`. Any other `err` that isn't `nil` means a connection failure, a client timeout, or a connection that dropped in mid-stream.